Workload Identity Federation (WIF) on the Claude Platform is a replacement for static API keys. The credentials it provides have three properties: they are short-lived, they are scoped, and they are issued at request time. As a result, Anthropic says, an organization using WIF has no static Anthropic credentials that it must create or rotate, and none that could leak.